**A 400 that may have started an irreversible removal in the Claude API**

A 400 response from the Claude API does not always mean nothing happened. When an organization tries to delete `draining` External Storage (a bucket registered from its own cloud account), the 400 may signal that this very request began a removal with no way back. Retrieving the storage and reading `status.removal_started` settles the question: a value of true means a second delete, sent later, is needed to finish. The endpoint with this behavior is Delete External Storage, `DELETE /v1/organizations/external_storage/{external_storage_id}`.